Every change to a critical banking system must pass through change management, review and approval, and those processes were designed for changes written by a human and diffs reviewed by a human. Agents speed up the writing, so a modernization that used to be planned as a multi-year, all-hands effort can now end in months, or weeks. The surrounding organizational work often does not change, which makes mobilizing the organization the new bottleneck in place of producing changes. Anthropic's forward deployed engineers make this observation in "How to prepare for AI-driven code modernization projects," dated September 23, 2026.